**Update Bundle Plugins: HTTP 403 and 409 error codes**

Update Bundle Plugins, the beta Claude API method that replaces the Plugins of a Claude Tag Bundle, has five error codes with HTTP status 403:

- `api_key_scope_missing`
- `claude_tag_writes_not_enabled`
- `compliance_configuration_restricted`
- `organization_level_scoped_api_key_required`
- `remote_sessions_not_enabled`

It has one code with HTTP status 409, `slack_channel_set_up_settings_conflict`. Each of these is the value of `error.details.error_code` in the response body.